Seat maps drawn on a canvas are the trouble spot for a concert-ticket helper running on Claude Opus 5.5. The venue's ordinary pages work through element references, the handles such as `ref_3` that point at items in the page structure. On the seat map, Claude Opus 5.5 starts taking screenshots and clicking at coordinates instead, and the developer suspects a bug in her executor.

This is expected behavior of the browser use tool (`browser_toolset_20260801`). Element references are best-effort. Highly dynamic pages might not expose stable ones; examples are canvas-rendered interfaces, virtualized lists and pages that re-render on scroll. On those pages the fallback is screenshots plus coordinate clicks. Her executor should therefore implement `screenshot` and coordinate-based clicking properly. When a reference has gone stale, it should return an `is_error: true` result that says so, such as "Error: ref_3 is stale or not found on the current page."